# Deciding which documents a lesson needs

When Claude fills the `documents[]` array of `lesson.json` in the `k12-lesson-plan-creation` skill from anthropics/k12-teacher-skills, a few questions determine the document set.

**Which documents are always present?** Two, both with `audience: "teacher"`. The `lesson_plan` follows the subject file's section structure. The `observation_template` holds how-to-use, look-fors, misconceptions, a `fill_table` (a grid to write in) for student notes, and the exit-ticket sort.

**Will students hold a printed page?** If so, add `student_materials` with `audience: "student"`. If not, leave it out; a K-2 phonics or oral lesson may have none. A source-heavy lesson may need it plus a separate `source_packet`.

**Is only one task oral?** A task registered in the `shared` block as a faceted object can set its `student` facet to `null`, and nothing prints on the worksheet for it. When the facet has content, the student page shows it first, then any `stimulus` blocks, and nothing more.

**Did the teacher ask for leveled or tiered materials?** Label them Group A, Group B and Group C, where A is below grade level, B is at grade level and C is above. Wording about levels belongs only in teacher-facing documents.

**Is the handout wide?** Add `"orientation": "landscape"`. Without it the page is portrait. Design pages are laid out that way, but the Word renderer ignores the setting.

Whatever the answers, each entry is a full page of this shape:

```
{id, audience: teacher|student, eyebrow, title, meta?, theme?, sections[{heading, blocks[]}]}
```

The `meta` and `theme` fields are optional. A section's `heading` is its title and a block's `label` is a short lead-in, so a task's name goes in one of the two and not in both.